**My teammate pair-programs with Claude Fable 5.1 and likes it. My overnight batch jobs on the same model stall, waiting for someone to type "go ahead." Why the difference?**

You are both seeing one behavior. When nothing in the prompt pushes it to finish, Claude Fable 5.1 sometimes closes a turn by describing what comes next ("Next, I'll …") rather than doing it, or by asking "Shall I apply this?" about a step the original request already covered. The work then waits for "continue" or "go ahead." In pair programming and other human-in-the-loop settings, someone is present to answer, so those pauses fit. Overnight nobody replies, and the model's long-horizon capability goes partly unused. A system prompt nudge to finish the whole task mitigates this.